**My app has Claude generate an HTML page per case. I was going to list those pages on the `results.jsonl` row, same as my input files. Correct for the claude-api skill's eval format?**

No, the row is for input artifacts. In the claude-api skill's eval format, an output artifact goes in the trace, the saved transcript of a case, on the turn that produced it:

```json
{"role":"assistant","content":"...","attachments":[{"kind":"html","ref":"baseline/out/case_3.html"}]}
```

Have the runner write the file itself under the variant directory, which is `baseline` in this example and `v<N>` for later variants. The `ref` is the path relative to the flow root, the eval's directory. The full report viewer then renders the page from that attachment, while the lite report links the trace file and leaves you to open the path.